`output_config` is the Claude Messages API request field that holds `effort`, the control for thinking depth under adaptive thinking (the mode in which Claude determines when and how much to think). `effort` takes the place of a token budget in this mode. Its five levels, ordered from least to most thinking, are `low`, `medium`, `high`, `xhigh` and `max`. Whether `xhigh` and `max` are supported depends on the model. This request sets `medium` on Claude Opus 5.6:

```json
{
  "model": "claude-opus-5-6",
  "max_tokens": 16000,
  "thinking": {"type": "adaptive"},
  "output_config": {"effort": "medium"},
  "messages": [{"role": "user", "content": "Review this caching design."}]
}
```